A language trainer at a hotel group wanted a small practice page on which receptionists could record a greeting aloud and get Claude's comments. So far they recorded on their phones and typed out what they had said.

A live artifact, a web page that Claude saves, fits this once an administrator allows device access. For third-party (3P) deployments, Claude Desktop v20.3155.1 (2026-12-24) added `artifactsDeviceAccessEnabled`, which is off by default. If it is `true`, a live artifact can ask each person for the camera or microphone, and it can save what it captures or send it to Claude. The trainer asked her administrator to set the key to `true`, and each receptionist was then asked by the page for the microphone. On Windows, the camera works once the app has restarted.